**Failover after an STS error**

An STS error in the Claude apps gateway's log, accompanied by hints on what to check, means the gateway couldn't obtain role credentials for an Amazon Bedrock upstream. It never falls back to that upstream's own identity for the request and instead moves on to the next entry in `upstreams`. Review what follows in the list: an entry that assumes no role would handle the request under its own credentials, so include one only deliberately. This behavior applies to upstreams configured with `assume_role`, available from Claude Code v2.1.281.